A developer is building a workflow around long supplier contracts. For some steps she needs the whole contract in a clean format, and for others she needs only a handful of fields, such as the parties and the renewal date.

LlamaParse, available to Claude as a marketplace plugin, covers both needs with two separate capabilities. Parsing converts an entire document into structured markdown, JSON, or HTML, which the listing describes as "ready for downstream agentic reasoning." Extraction works from a defined schema, meaning a specified set of information to look for, and pulls only what is relevant out of a long document.

She would parse when later steps need the complete contract and extract when they need just her chosen fields. The plugin requires a LlamaParse account.